**Decision guide: what will Claude's code execution tool cost for this request?**

Code execution gives Claude a sandboxed container for running Bash commands and handling files. Whether it adds a charge depends on the other contents of the API request. Work through these questions in order.

**1. Does the request include `web_search_20260209`, `web_fetch_20260209`, or a later version of either?** If so, code execution calls add nothing to the bill. You pay the standard input and output token costs, and the remaining time questions do not apply.

**2. If neither is included, how long does execution run?** Billing is by execution time, which is tracked separately from tokens. The minimum is 5 minutes.

**3. Does the request carry files?** Under time-based billing, files are preloaded onto the container. Execution time is therefore billed even when Claude answers without calling the tool.

**4. Has your organization passed its monthly allowance?** The first 1,550 hours each month are free. Beyond that point the rate is $0.05 USD per hour, per container.

**5. Are you sending the work through the Messages Batches API?** The tool is allowed in batch requests. Its calls are priced identically to calls made in regular Messages API requests, so the answers above hold for both routes.

| Situation | Code execution charge |
| --- | --- |
| Qualifying web search or web fetch version included | None beyond tokens |
| Not included, organization within 1,550 hours this month | Covered by free hours |
| Not included, organization above 1,550 hours | $0.05 USD per hour, per container |